**Five mistaken assumptions about OpenTelemetry export from the Claude API**

The Claude API sends spans to destinations, each an OTLP endpoint with its credentials. These beliefs about the feature are wrong.

**"A Console Admin API key is the natural credential for editing destinations."** The API refuses that key for destination changes every time, and it refuses other API keys by default. Sign in to the `ant` CLI as an admin, or use an `org:admin` token for a service account that has the admin role.

**"A refused credential rotation is harmless."** When the API turns down the key, the destination's headers keep their old credentials. Deliveries start to fail as soon as the observability platform revokes them. Rotation jobs should send the `org:admin` token.

**"Signing in with `--profile` affects only that command."** The profile becomes the active one. SDK clients and `ant` commands that name no profile pick it up, except when `ANTHROPIC_API_KEY` is set. The sign-in prints the name of the profile that was active before, and `ant profile activate` with that name restores it.

**"All except is just Selected written the other way round."** They differ for future workspaces. **All** covers the whole organization, including the Default Workspace and workspaces created later. **All except** works like **All** without the workspaces you pick. **Selected** covers your picks and nothing more. A workspace can also feed several destinations, since spans go to each enabled destination covering the workspace where the request or session runs.

**"Every request in a covered workspace produces spans."** A request whose W3C `traceparent` header has the sampled flag off produces no request span and no spans below it. In applications that use the Anthropic SDK, the application's OpenTelemetry sampler sets that flag.